**Estimating effort: we compact whole conversations on the Claude API today, and product wants the last exchanges left verbatim. Is this a rewrite?**

No, the two versions differ in what you send for compaction and in the swap. The pattern you want is keep-tail compaction (beta, header `compact-2026-09-04`).

First, a standard loop sends the whole history in the compaction request, while the keep-tail version sends only the older messages. Second, the swap is the step that replaces your history after a successful compaction. A standard loop swaps in the returned message alone, and the keep-tail version swaps in the returned message followed by the kept turns.

Your `stop_reason` check stays as it is. So does every request after the swap, and the rules for continuing from the summary apply unchanged.